With one afternoon to shrink the Claude API bill and strict orders not to make answers worse, the maintainer of a museum's visitor-guide chatbot has to choose what to fix first. The bot sends the same long exhibit catalog on every turn.

Prompt caching, which caches repeated context, should come first. Anthropic calls levers that cut spend without touching quality "free wins": prompt caching, token hygiene, a prompt audit against the model in use, and batch processing at 50% off for work that can wait up to 24 hours. Its guide to optimizing for cost and intelligence ranks prompt caching as the largest of them, and in its measurements caching was usually the largest lever of any kind.

One example is a 20-issue triage job on Claude Sonnet 5, which cost $3.36 USD a run with caching off and $0.57 USD with caching alone.